# Worked example: reading inventory and production rows in claude-for-manufacturing

These rows follow the consolidated dataset contract of the claude-for-manufacturing plugin, which defines the file that `data-consolidate` emits. Long rows wrap onto further lines.

```
# inventory
site,source_system,source_ref,as_of,join_status,mismatch_class,
part_number,part_number_verbatim,location,qty,uom

Fairview,netsuite,inventory/FG-A12,2026-09-08T06:10:00-04:00,matched,,
PN-4471-B,PN-4471-B,FG-A12,240,each

Fairview,netsuite,inventory/WIP-CELL-B,2026-09-08T06:10:00-04:00,matched,,
PN-4471-B,PN-4471-B,WIP-CELL-B,60,each

# production_output
site,source_system,source_ref,as_of,join_status,mismatch_class,
production_wo,production_wo_verbatim,part_number,part_number_verbatim,
part_revision,qty_good,qty_scrap,uom,shift

Fairview,mes_export,prod-output-20260901.csv:88,2026-09-01T09:10:00-04:00,
unmatched,7,WO-88231,WO-88231,PN-4402-A,PN-4402-A,,120,3,each,1
```

**Inventory.** PN-4471-B has 240 pieces in finished goods and 60 still at cell B. Inventory quantity means on-hand at one location, so the part needs two rows. Containment reads this breakdown.

**Production.** The WO-88231 row reports 120 in `qty_good` and 3 in `qty_scrap`, the two quantities of the `production_output` tab, and both are paired with the `uom` value `each`.

**Join status.** The `join_status` column records how a row joined, and `mismatch_class` (1–8) classifies a failure. This row is `unmatched` with class 7, a date-window mismatch, so it is not an orphan. An `unmatched` row of class 1 would be an orphan, and the consuming skill would name it in its output. Had the row been `proposed_normalization`, meaning it matches only once a proposed fix is approved, it would count as not joined. No total would treat it as matched, and any figure using it would appear as provisional, with both spellings and the fix awaiting a yes.

**If the inventory tab were missing.** A consumer faced with an absent tab reports on what exists, names the missing entity and never treats it as empty. Without `inventory`, the `ncr-writeup` skill cannot place parts from the dataset. It asks location by location, or reads the ERP (NetSuite or Infor M3) or an inventory export, and records each answer as unverified until confirmed. Absence never becomes zero on hand.